A junior developer at a real-estate agency is moving virtual home tours from a small embedded panel to a full-page call. He plans to copy his joining code across unchanged and wonders whether the two versions match.

They differ in the Embed Meetings examples of the Zoom plugin, in Anthropic's knowledge-work-plugins repository. Component View, the Zoom Meeting SDK's embedded mode, spells the parameter `password` and calls `client.join()` with `await`. Client View, the full-page mode, spells it `passWord` with a capital W, and its `ZoomMtg.join()` takes `success` and `error` callbacks.

```javascript
// Component View
await client.join({
  sdkKey: SDK_KEY,
  signature: signature,
  meetingNumber: '123456789',
  password: 'password',
  userName: 'John Doe',
  userEmail: 'john@example.com'
});

// Client View
ZoomMtg.join({
  sdkKey: SDK_KEY,
  signature: signature,
  meetingNumber: '123456789',
  passWord: 'password',
  userName: 'John Doe',
  userEmail: 'john@example.com',
  success: (res) => { console.log('Joined meeting', res); },
  error: (err) => { console.error('Join error', err); }
});
```

To follow the Client View example, he renames the parameter and adds both callbacks.